**Q: I'm new to this. If I set a base URL so Claude Code goes through our LLM gateway, will it figure out which provider sits behind the gateway?**

It won't. Pointing `ANTHROPIC_BASE_URL` at a gateway connects Claude Code in the Anthropic Messages format:

```bash
export ANTHROPIC_BASE_URL=https://gateway.example.com
```

Use your gateway's real address in place of the example. Connected like this, Claude Code treats the gateway as though it were the Claude API, and it can't tell which upstream provider the gateway forwards to. It therefore sends its full capability set even if the traffic ends up at Amazon Bedrock or Google Cloud's Agent Platform, and the gateway is responsible for bridging any difference in what that upstream accepts.